**Comparing the directories of the clinical-trial-protocol-skill**

Three directories divide the work of the clinical-trial-protocol-skill, the protocol generator for medical devices or drugs in Anthropic's life-sciences repository. One holds the steps, one holds code, and one holds results.

**`references/` holds the steps.** Each workflow step is an independent subskill file. In order, they are `00-initialize-intervention.md`, `01-research-protocols.md`, `02-protocol-foundation.md`, `03-protocol-intervention.md`, `04-protocol-operations.md` and `05-generate-document.md`, the last of which handles NIH protocol generation.

**`scripts/` holds utility code.** Statistical power analysis is done by `sample_size_calculator.py`, and the calculator's unit tests are in `test_sample_size_calculator.py`.

**`waypoints/` holds the analysis data,** all of it stored as JSON or markdown. The JSON files are:

| File | Contents |
|---|---|
| `intervention_metadata.json` | Intervention info, status, initial context |
| `01_clinical_research_summary.json` | Similar trials, FDA guidance, recommendations |
| `02_protocol_metadata.json` | Protocol metadata |
| `02_sample_size_calculation.json` | Statistical sample size calculation |

Protocol text goes into the markdown files:

| File | Contents | Step |
|---|---|---|
| `02_protocol_foundation.md` | Protocol sections 1-6 | 2 |
| `03_protocol_intervention.md` | Protocol sections 7-8 | 3 |
| `04_protocol_operations.md` | Protocol sections 9-12 | 4 |
| `02_protocol_draft.md` | Complete protocol, concatenated | 4 |

Similar names appear in two places and are easy to confuse. Subskill files use hyphens, as in `references/02-protocol-foundation.md`, and their outputs use underscores, as in `waypoints/02_protocol_foundation.md`.